L'Oréal's internal AI platform, across which the company deployed Claude, reached 15,000 daily unique users, 33,000 weekly unique users and 44,000 monthly unique users. According to the Claude case study on L'Oréal, these users generated 2.5 million messages per month. That message count was across multiple models on the platform.